Inside an airline caterer's job scheduler is a home-made throttle that groups outgoing requests by credential. Everything sent with the Compliance Access Key shares one counter, sized for the Compliance API. A new hourly job uses that key to list plugins and plugin versions in the company's Claude Enterprise organization, and the developer has to decide which counter it belongs to.

The endpoint decides, not the key. Plugin reads go to the Plugins API, which is part of the Admin API, so they count against the Admin API's rate limits even when a Compliance Access Key authenticates them. They don't count against the Compliance API's limits. The throttle should therefore group by API: calls such as `GET /v1/compliance/organizations` on one counter, and plugin reads on an Admin API counter. The key can make those reads while the Compliance API is on and it has `read:compliance_org_data`.